Sales emails pile up in the shared inbox of a video-conferencing startup, and someone copies four details from each into a spreadsheet: who wrote, their address, the plan they mention and whether they want a demo.

JSON outputs on Claude Platform can produce those four columns. The developer sends this schema in `output_config.format` with `type: "json_schema"`. Every property appears in `required`, and `additionalProperties` is `false`:

```json
{
  "type": "object",
  "properties": {
    "name": {"type": "string"},
    "email": {"type": "string"},
    "plan_interest": {"type": "string"},
    "demo_requested": {"type": "boolean"}
  },
  "required": ["name", "email", "plan_interest", "demo_requested"],
  "additionalProperties": false
}
```

Given an email saying that John Smith is interested in the Enterprise plan and wants to schedule a demo, `claude-opus-5-6` returns JSON like this in the text content block:

```json
{"name": "John Smith", "email": "john@example.com", "plan_interest": "Enterprise", "demo_requested": true}
```